`Waiting for background work to finish` is the start of a line that Claude Code prints to stderr during a non-interactive `claude -p` run. It appears when stderr is a terminal and the run has waited five seconds for background work, and it names the work being waited on. With `json` or `stream-json` output, the line prints only when stdout isn't a terminal, so the JSON that a script reads never carries it.